How does an agent in Claude's Managed Agents get its Agent Skills, the bundles of instructions and optional resources that Claude uses when relevant? Mounting a GitHub repository on the session is one answer, since skills can be loaded from that repository. The other answer sits in the agent's own definition, where skills are attached directly. The field that holds those attached skills is the agent's `skills` array.